**Got a 400 with `scan_failed` from the Claude API's plugin endpoints. Does that just mean the scan hasn't finished yet?**

No. `scan_failed`, returned with HTTP status 400, means that a Plugin version did not pass its content scan, and as a result that version cannot be served. The error's `details` object is a `ScanFailedErrorDetails`, with two fields: `error_code`, set to `"scan_failed"`, and `plugin_version_id`, a string naming the version that failed.

A scan still in progress has a different code in the organization Plugins resource. That one is `scan_pending`, sent with HTTP status 409, and it tells you to retry once the scan finishes.